Logging instructions placed in the system prompt are one of the debugging techniques for Claude Managed Agents (beta). They ask the agent to summarize two things: what it did and what it found. An example of such an instruction is "When you finish, summarize the steps you took and what you found." The technique sits beside checking `session.error` events and reviewing tool results.